A property management company has routed its maintenance-ticket MCP server through a Claude Enterprise MCP tunnel. Staff sign in through an OAuth authorization server that lives inside the office network. The developer is about to ask an Owner to add the connector the usual way.

When the authorization server is inside your network, or its source-IP allowlist blocks Anthropic, first find its case. Two cases replace the standard connector steps:

- **It has no route on the tunnel:** follow the procedure to set up OAuth sign-in.
- **It has a route and no split metadata:** set the Tunnel OAuth configuration.

The standard steps, which leave **Tunnel OAuth configuration** off, remain for the third case, a route plus published split metadata, after a check of `authorization_servers`. The developer finds no route for the authorization server, so he sets up OAuth sign-in.